A freelance web developer named Andre has a client bug waiting and wants to know how he would hand something like it to an AI coding agent for the first time. He is unsure what to set up and what the agent does after it gets the job.

Anthropic's webinar "Claude Code: Foundations" teaches that first handoff to Claude Code in order. The user installs the CLI, the command-line interface for Claude Code. Next, the user points it at a real repo. Then the agentic loop runs on a live bug.

The webinar names four steps in that agentic loop: read, plan, act, observe. Reading comes first, planning follows, action comes third, and observation is the last step. Andre can watch this sequence on demand before trying it on his own repository.